**Granting a member a higher spend limit after they ask for one**

When a member of a Claude Enterprise organization requests a larger usage credit cap, the request carries no requested amount, so the admin chooses the new figure. Granting it means writing a per-user limit at that figure and marking the pending request `approved`. One call in the Claude Enterprise Admin API does both, given a key scoped `write:spend_limits`:

```
POST /v1/organizations/spend_limit_increase_requests/{spend_limit_increase_request_id}/approve
```

The new limit goes in the `amount` field. This API is a public beta, and it works only for Enterprise plans that have usage credits turned on.